A reporting tool might draw token usage and cost figures from the Usage and Cost Analytics API, and engagement, adoption, cost and usage reports from the Claude Enterprise Analytics API. It does not need a separate scope for each one. A single scope on an Enterprise Admin API key, `read:analytics`, grants read access to reports from both APIs.